Priya maintains the runner fleet for a games studio and ships a new container image most afternoons. Each rollout cuts into whatever her colleagues are doing in their Claude Code cloud sessions, so she has been postponing updates until late at night.

Her fleet is a Claude Code self-hosted environment, which runs cloud sessions on runners inside a company's own network and is in public beta on Team and Enterprise plans. By default, a runner begins its graceful shutdown, called a drain, on the first stop signal. The flag `--defer-shutdown-max-min <n>` lets a runner that is being restarted keep serving the sessions it holds for up to `n` minutes. It requires Claude Code v2.1.238 or later. Priya adds it to the runner's arguments:

```yaml
- --defer-shutdown-max-min
- "30"
```

She also raises the host's stop timeout to cover those 30 minutes plus 155 seconds, the extra time needed at default settings.